Up to 1,000 different analytical steps, planned and executed autonomously, is the figure Anthropic reports for one company's Claude-powered analytics agents. The same agents can take in as much as 150,000 tokens of complex marketing and financial data. Both numbers are maximums, and they come from Anthropic's customer case study of Triple Whale, a North American ecommerce company whose agents analyze data for brands.